**Q: How do I deploy one of the anthropics/financial-services agents to Claude Managed Agents?**

From the `managed-agent-cookbooks` folder, run the deploy script with the template's slug, which is its name, such as `gl-reconciler`:

```
../scripts/deploy-managed-agent.sh <slug>
```

The script does three things. It uploads the skills, creates the leaf workers (the subagents that the main agent delegates to), and calls `POST /v1/agents` with the resolved config. Two files come with every managed-agent template in the repository: a `steering-examples.json` file, and a per-agent README that covers that agent's security tier and its handoffs.